**The `claude-ai-mcp` GitHub issue tracker for unexplained authorization failures**

The issue tracker at https://github.com/anthropics/claude-ai-mcp/issues is where a developer reports a Claude connector whose OAuth flow completes on the developer's server while the connection still fails. "Completes" here means the server's logs show the token being issued. The issue should include the `ofid_` reference ID, which can be copied from the error URL after reproducing the failure, together with the timestamps from the server's OAuth logs.